**Q: Security reviewer here. Does launching Claude Code from a `claude-cli://` link skip our permission rules or the project's `CLAUDE.md`?**

No. A session started from a deep link (a `claude-cli://` URL that opens Claude Code in a terminal) is governed like any other session. The permission rules and the `CLAUDE.md` file for the directory that the link selects apply the same way they would if the user had started Claude Code there by hand. Claude Code can also ask the user to trust that directory first.

The link's prompt doesn't bypass the user either. It's placed in the input box and isn't sent until the user presses Enter, and a warning line reading `Prompt from an external link` appears below the box until the prompt is sent or cleared.